**Should I poll Managed Agents events with `httpx` or use the Anthropic SDK?**

*Our Python codebase already has `requests` and `httpx` helpers everywhere, and I usually skip vendor SDKs for a simple poll. Is there any reason to treat Claude Managed Agents session events differently?*

Prefer the Anthropic Python SDK over raw `requests` or `httpx` calls here. Install it with `pip install anthropic`, and fetching events takes one beta call:

```python
import anthropic

client = anthropic.Anthropic()
events = client.beta.sessions.events.list(session_id=session.id)
for event in events.data:
    print(f"{event.type}: {event.id}")
```

Hand-written loops come with a known trap. Settings such as `timeout=(5, 60)` or `httpx.Timeout(120)` are per-chunk read timeouts, so they don't limit how long the whole call lasts. If you still write the HTTP layer yourself, add your own deadline with `time.monotonic()` or `asyncio.wait_for()`.